# What Enterprise Frontier Safeguards is

Enterprise Frontier Safeguards (EFS) is a Claude Platform offering that gives eligible organizations Zero Data Retention (ZDR) while they use Claude's most capable models, Claude Fable 5.2 among them. Anthropic keeps no copy of the organization's prompts and responses. EFS is in beta, and an organization uses it under its agreement with Anthropic.

The central term is Sealed Safety Data. It means the prompts, the responses and the model reasoning, all encrypted in Anthropic's format. EFS writes this data to storage that the customer owns. Ownership of the storage does not bring access to the contents: your team cannot read Sealed Safety Data even though it sits in your bucket.

That bucket is mandatory. The alternative location is Anthropic-managed storage, where Anthropic holds encrypted copies of a workspace's prompts and responses. Because Anthropic holds those copies, such a workspace is not on EFS.

The second term is Safety Case, a case flagged by automated safety monitoring. Anthropic runs the monitoring, but under EFS its reviewers do not look at the results. Anthropic Human Review is always off, and people at your organization review each Safety Case.

EFS delivers these two parts together: customer-owned storage for Sealed Safety Data, and review of Safety Cases by your own team. It suits an organization that wants Claude's most capable models and needs its Sealed Safety Data to stay in its own cloud account.